List responses shaped as `{ data, has_more, first_id, last_id }`, file objects with no `expires_at`, and a mandatory `Content-Type` on the uploaded file part are all signs of the beta behavior of the Claude Files API. So is paging with `before_id` and `after_id`. The API has left beta and asks for no beta header, and nothing forces an existing integration to migrate. The beta behavior continues for as long as requests send `anthropic-beta: files-api-2025-04-14`.